An unfiltered List request to the Files API returns every file uploaded to the account. A developer looking for the results of one Claude Managed Agents session usually wants a narrower set: just what that session wrote to `/mnt/session/outputs/`. The filter that produces this narrower set is `scope_id`. It is sent as `GET /v1/files?scope_id=...`, or passed to the SDK's `client.beta.files.list` together with `betas: ["managed-agents-2026-04-01"]`.